**My policy template stamps an account-match condition and a network range onto every KMS key. Should the key for Claude Platform on AWS be an exception?**

Yes, strip both from this key. For a customer-managed encryption key (CMEK) on Claude Platform on AWS, the policy shouldn't carry an `aws:SourceAccount` condition. When Anthropic calls your AWS KMS key, the source ARN is the only one of those two values it sends. IP-based restrictions don't belong in the policy either.

The account scoping you want comes from `aws:SourceArn`, whose value contains your account ID: `arn:aws:aws-external-anthropic:*:<AWS_ACCOUNT_ID>:workspace/*`. Keep that condition on both statements that name the service principal `aws-external-anthropic.amazonaws.com`.